The Mitratech Legal plugin for Claude, which works with Mitratech TeamConnect, offers more than record, invoice and approval tools. Its Claude marketplace listing also names `get_category_definition`, `get_custom_field_definitions`, `get_custom_fields`, `get_lookup_items`, `list_lookup_tables`, `get_project_field_catalog`, `list_project_types`, `list_object_types`, `get_rule` and `get_search_view`. Those ten tools sit in the same list as the plugin's other tools.